**Three areas to review when securing a plugin's MCP servers**

A developer checking the safety of the Model Context Protocol (MCP) servers in a Claude Code plugin has three topics to work through: local servers that communicate over standard input and output, connections made across a network, and the tokens used to authenticate. That three-part split, titled stdio security, network security and token management, comes from "MCP Server Types: Deep Dive". The document is the server types reference in the mcp-integration skill of the plugin-dev toolkit, published in anthropics/claude-plugins-official.